**I'm building a little chat loop in Rust. After Claude's first answer, do I copy its text into a new assistant message by hand?**

No copying is needed. The Anthropic Rust SDK (beta) lets you append the reply itself to the parameters with `add_message`, followed by the user's next turn:

```rust
let reply = client.messages().create(&params).await?;
let params = params
    .add_message(reply)
    .add_message(MessageParam::user("Tell me more."));
let reply = client.messages().create(&params).await?;
```

Note that `create` receives `&params`, a reference, so the parameters remain yours to extend after the call. The first `add_message` records Claude's reply, the second adds your new message, and the second `create(&params)` sends the longer conversation. Repeat those steps for each further turn.